**Q: Been in one Claude Code session for hours. Is there a simple routine for cleaning up its memory?**

Yes, three steps check and tidy the context window, Claude's finite working memory:

1. Run `/context` and find what takes up the most space.
2. Run `/compact` if you are continuing the same feature. It summarizes the session so far and keeps a memory of your work, but it can lose details. Run `/clear` instead if you are starting something new. It removes everything, leaving no memory of the previous session.
3. Run `/context` again to see what changed.

For a feature still in progress, the sequence is:

```
/context
/compact
/context
```